**`write:rbac_groups` and the `scim` exception**

`write:rbac_groups` is the scope required by the group `POST` and `DELETE` endpoints of the Admin API in Claude Enterprise. With it, an Enterprise Admin API key can create a group, rename it, delete it, and add or remove members. The scope stops at groups whose `source_type` is `"scim"`. Those are provisioned by the identity provider, which owns both their name and their membership, so the API cannot alter them.